An engineering lead at a logistics startup is planning a background assistant that follows shipments across many days. She has chosen Claude Managed Agents and needs to know which pieces her team must still write.

A diagram in William Hu's guide "Building always-on agents" (November 13, 2026) divides the work. With Claude Managed Agents, schedules, memory, permissions, and the session and run are built in. A run is one period of work, and a session is the transcript of messages and tool calls that it works inside.

Three parts are left to the developer: follow-up timers, the event inbox and the outbox. The event inbox is a durable list that holds events ready to start a run, and the outbox holds outgoing messages until they are delivered. Hu adds that a formal outbox is only needed to pace messages or let the agent recover from errors.